**Q: My impression is that an Agent Skill is always a short page of instructions, maybe a hundred lines at most. Is that the case?**

That describes only the simple end. Anthropic illustrates the range of Agent Skill complexity with three examples:

- A simple skill, "Status report writer," runs to about 100 lines and covers templates and formatting.
- An intermediate skill, "Financial model builder," is about 800 lines and handles data retrieval and Excel modeling with Python.
- A complex skill, "RNA sequencing pipeline," has 2,500+ lines and coordinates HISAT2, StringTie and DESeq2 analysis.

According to Anthropic, early skills were simple documentation references, while newer ones include multi-step workflows that span multiple tools.